The zoom-video-sdk-flutter skill, part of the partner-built Zoom plugin in anthropics/knowledge-work-plugins, characterizes the Zoom Video SDK for Flutter as having a helper-based API surface and an event model, the subject of its `concepts/sdk-architecture-pattern.md` document. One of its core notes draws the practical consequence: "Integration is strongly event-driven; bind listener flows early." A separate example, `examples/event-handling-pattern.md`, covers listener mapping and action routing.